Developers who use Claude Code through the VS Code extension or the Claude desktop app, rather than a terminal, take a different route to in-session security review. VS Code users open the **Manage plugins** dialog and install security-guidance from there. Desktop app users working in a local session add security-guidance with the desktop app's own plugin install steps. SSH sessions in the desktop app are a separate case, where the plugin belongs on the remote machine.